A tide-forecasting company calls Claude in three places: its mobile app through the Claude API, its harbor dashboard on Claude Platform on AWS, and a research tool on Claude Models on Google Cloud (Anthropic managed). One engineer wants a script that forwards request traces from all three to the monitoring system, using a single secret.

The script needs to add an OpenTelemetry destination on each platform through the Admin API. A destination gives Claude an observability platform's OTLP endpoint and the way to authenticate with it. One secret won't cover all three, because each platform has its own admin credentials:

- **Claude API:** an admin sign-in to the `ant` CLI, or an `org:admin` token for a service account with the admin role.
- **Claude Platform on AWS:** requests signed with AWS credentials.
- **Claude Models on Google Cloud (Anthropic managed):** Google Cloud credentials, used with the SDK, the CLI or HTTP requests.